**Q: I'd like my Claude Managed Agents workflow runs to divide documents by vendor and carry on if an agent fails. How do I influence that?**

Tell the agent. In Claude Managed Agents (beta), the agent that the session runs writes each workflow, the program that runs many agents and combines their results, and you can guide how a run does its work through what you tell that agent. How the run splits the work and what it does when an agent fails are both things you can guide. You could say, "Split the documents by vendor. If an agent fails, continue with the rest and report what failed." Asking for that report is useful, since a run whose program handled a failure can still end `completed`.